**Q: Deal Desk workshop, left rail is empty. How do I list sessions?**

Fill in TODO 1 in `app/api/sessions/route.ts`. The Deal Desk starter, part of Anthropic's Claude Managed Agents workshop, uses the smallest possible SDK call here: ask for up to 30 sessions and return the page's `data` as JSON.

```ts
export async function GET() {
  const page = await client.beta.sessions.list({ limit: 30 });
  return Response.json(page.data);
}
```

Return `page.data` rather than the whole `page` object, as the comment in the stub suggests. The left rail polls this route, so sessions show up there once the handler works, with no need to reload the browser.